If the feared failure is "the production database gets deleted," Jason Clinton's advice is to remove the delete verb entirely, since in his account an action missing from the tool list is one the agent will never attempt. His caveat concerns Claude Code and Claude in Chrome, which allow more freedom and carry more risk when poorly governed, because an engineer's command line CSP tool or browser could serve to delete a production resource. Restricting individual connector actions, such as reads and searches without deletes or drafts without automatic sending, is available to admins per role and org-wide in Claude Cowork and Claude Enterprise Chat.